**What exactly should I type into Claude Cowork to get a design system drift report?**

With your screenshots, PR diffs, tokens file and component inventory in a working folder that Claude can access, paste this prompt:

```
Review the shipped screens and open PRs in this folder against our design system. For each one, list every place it drifts from our tokens, components, spacing, or interaction patterns, rate the severity, and suggest the system-compliant fix. Skip anything that already matches.
```

For every screen and PR, the prompt asks for three things: the list of departures from the system, a severity rating and a fix that complies with the system. Its last sentence keeps compliant work out of the report.